Zero Data Retention (ZDR) does not currently cover Claude Managed Agents (beta), with one exception: self-hosted Managed Agents under Legacy ZDR. Managed Agents is also not currently eligible for HIPAA Business Associate Agreement (BAA) coverage. Its sessions are stateful resources, and a session's transcript persists until you delete it.